**gcloud one-liner to see if our retired bucket is still getting data?**

*Workspaces moved off already. Google Cloud.*

List `slab/`, where Sealed Safety Data arrives in an Enterprise Frontier Safeguards (EFS, in beta) customer-owned bucket, and add `--recursive --long`. Substitute your own bucket name and Anthropic organization ID:

```bash
gcloud storage ls --recursive --long gs://acme-claude-retention/8a3f2c1e-5b7d-4e9a-a1c6-2f4e8d0b7c35/safeguards-data/slab/
```

Pair the listing with traffic. Send test requests, with no sensitive data in them, from each workspace that you moved off, and rerun the command until no new objects arrive. Use this check even if the Claude Console already shows **Draining**, since that status can appear early and has no end date.